The `"disabled"` type of the Messages API `thinking` field stops Claude from reasoning ahead of its answer:

```text
thinking: {"type": "disabled"}
```

It is not a universal switch. Only models that accept the value honor it, and just a few models let a developer turn thinking off. When the aim is cheaper or quicker routine requests, lowering effort, the control over how many tokens Claude spends on a response, is the better first step.